**Confirming a custom tool call without the word "custom" in the field**

Having found a paused `agent.custom_tool_use` event with `id` `sevt_abc123`, a developer on the Claude Managed Agents beta (`managed-agents-2026-04-01`) might reach for `custom_tool_use_id` to approve it. That field is for reporting output in `user.custom_tool_result`. Approvals and refusals reference the paused event's `id` under one name, whether the event is `agent.custom_tool_use`, `agent.tool_use` or `agent.mcp_tool_use`. In `user.tool_confirmation` that name is `tool_use_id`:

```json
{
  "events": [
    { "type": "user.tool_confirmation", "tool_use_id": "sevt_abc123", "result": "allow" }
  ]
}
```